`client.beta.files.list` and `client.beta.files.download` are the TypeScript SDK calls that retrieve what a Claude Managed Agents (beta) agent wrote to `/mnt/session/outputs/` during a session. The list call takes the session ID in `scope_id` and `["managed-agents-2026-04-01"]` in `betas`. The download call takes a file's `id`. Files you mounted are in the list too, so anything that is not `downloadable` is skipped.

```typescript
const files = await client.beta.files.list({
  scope_id: session.id,
  betas: ["managed-agents-2026-04-01"],
});
for (const f of files.data) {
  if (!f.downloadable) continue;
  const resp = await client.beta.files.download(f.id);
}
```